# Code review: a Docker Compose script for replacing a Claude Enterprise MCP tunnel connect token

A teammate had already stored the new connect token (the credential the tunnel client reads at startup) and proposed this switch:

```bash
OLD=$(docker compose ps -aq tunnel-client)
docker compose up -d --no-deps --no-recreate --scale tunnel-client=2 tunnel-client
NEW=$(docker compose ps -aq tunnel-client | grep -v "$OLD")
docker stop "$OLD" && docker rm "$OLD"
```

**Lines 1 to 3: approved.** They capture the existing container as `OLD`, scale `tunnel-client` to two, and capture the added container as `NEW`. That added client reads the new token.

**Line 4: change requested.** It drops the old client without knowing whether the new one authenticated. Replace it with the guarded form:

```bash
sleep 5; docker logs "${NEW:?}" 2>&1 | grep "at capacity" ||
  { docker logs "$NEW" 2>&1 | grep "relay authenticated" && docker stop "$OLD" && docker rm "$OLD"; }
```

After five seconds this looks for `at capacity` in the new client's logs. Only if that text is missing and `relay authenticated` is present does it stop and remove the old container.

**Add output handling.** Seeing `relay authenticated` means continue. Empty output calls for one more run. If the rerun is also empty, or if `at capacity` is printed, the second tunnel client must be removed.

**Add preconditions.** The tunnel has to sit below its tunnel client limit, because the switch temporarily adds a client. Every step belongs in a single shell, where `OLD` and `NEW` stay defined, and the commands run from the install's deployment directory.